A team lead who maintains an internal plugin gets a question from a new hire: the menu entry for adjusting the plugin's settings has vanished. The plugin has an option with only one possible choice, and that choice is already its default.

This is intended behavior in the `/plugin` menu, where Claude Code manages plugins. Claude Code 2.1.336, released on December 3, 2026, stopped offering Configure options for a plugin option when its single choice is already the default.

One exception applies. If the plugin has command hooks, `/plugin` still offers Configure options in that case. The lead can tell the new hire that nothing is broken: their plugin has no command hooks, and the lone choice is already the default.